The `value` of `HTTPS_PROXY` in the Helm `values.yaml` of a Claude Enterprise MCP tunnel gives the forward proxy's address and should contain no credentials:

```yaml
- {name: HTTPS_PROXY, value: "http://proxy.example.corp:3128"}
```

Both the pod spec and the Helm history store this address, so anything secret inside it would be stored there too. When the forward proxy demands credentials, the preferred fix is a rule that admits the tunnel stack without them.